**Q: Our EFS tooling retries with backoff whenever reading a message gives a 404. I assumed the message just wasn't available yet and would show up eventually. Is that wrong?**

In two cases, yes: no number of retries will help. For a platform offering Enterprise Frontier Safeguards (EFS) to its customers on Claude Platform:

- An access token is unable to read a message in the organization that carries your customers' traffic.
- A message from a workspace that is linked to a user profile, or was linked in the past, can't be read by any key or access token.

In the second case, swapping credentials won't work either. Look for the message's Transcript in the bucket if you hold it. If your customer holds the bucket, they review it.